**I'd like my app to check and change someone's out-of-office setting in Zoom Mail. I believe reading it and changing it are listed as two separate scopes. Is that so?**

Yes, they are separate. Zoom Mail calls this the mailbox vacation response setting. The granular OAuth scopes reference in the Zoom plugin, kept in Anthropic's knowledge-work-plugins repository, lists it under the Zoom Mail Settings group. Getting the setting uses `email:read:setting_vacation`, and updating it uses `email:update:setting_vacation`. Both are also listed with an `:admin` variant, which gives `email:read:setting_vacation:admin` and `email:update:setting_vacation:admin`.